**Q: I stored a network secret on my Claude Code cloud environment and listed a host for it. Do I also have to allowlist that host?**

Usually not. Claude Code cloud sessions can reach the hosts listed on the environment's network secrets at any **Network access** level, whether **None**, **Limited**, or **Full**. That traffic takes a path that doesn't go through the session's network allowlist.

Two exceptions apply. First, certain hosts never get the secret, and listing one of them doesn't give sessions this access. Second, if your organization has the unified HIPAA configuration applied, an Owner has to allow the host before sessions can reach it, even though it appears on the secret.